Graham chairs a library's volunteer campaign committee and has no fundraising background. The Claude app gave him a gift pyramid, a chart of the gifts and qualified prospects needed at each giving tier, but he cannot tell which numbers should alarm him.

Adding the phrase "flag where I'm thin" solves this. It tells Claude to do the comparison against a typical pipeline and call out the prospect gap, instead of only stating gift counts and requirements. A full prompt might end with "and flag the tiers where I'm probably thin." In one example for a $2M campaign, Claude's response showed 94 gifts needed, 288 qualified prospects and 2 thin tiers. It put a Thin or Watch status on the top four tiers and added notes explaining why the $200K and $140K tiers were flagged Thin.